With thinking explicitly turned off, a subtitle translation service still sees its output cut short after upgrading to Claude Sonnet 5. The translations are about as long as before, and the output cap is the one that worked on Claude Sonnet 4.6.

The likely explanation is how text is counted. Claude Sonnet 5 uses a new tokenizer that produces approximately 30 percent more tokens for the same text. `max_tokens` is a hard limit on total output, so a value tuned for Claude Sonnet 4.6 might truncate equivalent output on Claude Sonnet 5.

The developer should raise `max_tokens`, treating 30 percent as an approximation: the exact increase depends on the content and the shape of the workload. Running real subtitle files through Claude Sonnet 5 shows how much room they need. If thinking is later left on, it shares that same limit.